Hobby beekeepers ask an advice app about mite treatments and hive diseases. It was built on Claude Fable 5.2 (`claude-fable-5-2`), and the developer assumed that a declined question would be handed to some other model automatically. Instead the request just ends with `stop_reason: "refusal"`.

That is the expected outcome. Refusal fallbacks, where the Claude API re-runs a declined request on another model, are opt-in, and without them a refused request simply stops. Code calling `claude-fable-5-2` should therefore include the server-side `fallbacks` parameter by default. In Python it is a beta call to `client.beta.messages.create` with two additions:

```python
betas=["server-side-fallback-2026-07-01"],
fallbacks=[{"model": "claude-opus-4-8"}],
```

The Batches API rejects the parameter. It is unavailable on Amazon Bedrock, Vertex AI and Microsoft Foundry and is not listed for Claude Platform on AWS; there, the client-side `BetaRefusalFallbackMiddleware` is registered on the client instead.